**I thought every `input_required` result in MCP had to include `requestState`. Otherwise how does the server remember the arguments I sent?**

It doesn't need to remember them, because the client sends them again. `requestState`, the opaque string a client echoes back to the server, is optional. In the Azure DevOps example of MCP SEP-2322 (Multi Round-Trip Requests, created 2026-02-03), the first `input_required` response to `update_work_item` leaves it out: the original arguments return with the retry, and nothing else has been gathered yet. The retry adds `inputResponses` and has no `requestState`:

```json
"params": {
  "name": "update_work_item",
  "arguments": {
    "workItemId": 4522,
    "fields": { "System.State": "Resolved" }
  },
  "inputResponses": {
    "resolution": { "action": "accept", "content": { "resolution": "Duplicate" } }
  }
}
```

For changes made after the SEP was finalized, see the current MCP specification.